A 3840x2160 monitor captured and sent at 1920x1080 has been reduced by a factor of 0.5. When Claude then asks to click at (700, 310), it is pointing at a pixel in the 1920x1080 image, and the real target lies at (1400, 620). Claude's numbers from the computer use tool always refer to the full-display screenshots it was given. For that reason an application on the Claude API retains its scale factor whenever it resizes.